"Preserved thinking" on Claude Platform means a set of checks applied to thinking blocks that a developer sends back from earlier turns. A thinking block is the part of a response that belongs to Claude's reasoning, and the checks determine whether Claude can use it again. They matter most when history is edited: changing the system prompt, the tools, or earlier messages can make later thinking blocks invalid.